Before building a support-ticket sorter, Aiko wants the smallest possible test: send one greeting to Claude from her Node.js server and print what comes back.

The Anthropic SDK for TypeScript does this with `client.messages.create`, which she awaits. Her request sets three fields: `max_tokens` (here 1024), `messages` (a list holding one entry with the role `user` and her text), and `model` (here `claude-opus-5-6`).

```js
import Anthropic from '@anthropic-ai/sdk';

const client = new Anthropic({
  apiKey: process.env['ANTHROPIC_API_KEY'],
});

const message = await client.messages.create({
  max_tokens: 1024,
  messages: [{ role: 'user', content: 'Hello, Claude' }],
  model: 'claude-opus-5-6',
});

console.log(message.content);
```

The awaited result is stored in `message`, and the reply is read from its `content` property. Once the greeting works, Aiko replaces `'Hello, Claude'` with the text of a real ticket and an instruction to sort it.